**Q: We manage Windows with Intune. My worry is that Claude Desktop updates itself and Intune then stops showing it as installed. Do I need to write my own detection logic?**

Anthropic publishes install and detection scripts for Intune that cover this case. They deploy the Claude Desktop `.msix` package as a Win32 app, and the purpose of that approach is that Intune keeps reporting the app as installed after the app updates itself. If you are preparing a Windows fleet for Claude for Government, start from those scripts. The README for them is at:

```
https://downloads.claude.ai/releases/enterprise/intune/Claude-Intune-README.md
```